**Q: What's in Client Snapshot?**

Client Snapshot is section 1 of the review prep document that the `/pre-meeting` skill builds in Anthropic's Claude for Financial Advisors plugin. The template lays it out as a two-column table with five rows. The first gives the household's names and ages, and the second gives the year they became clients and the date of the last review. Total AUM (assets under management) comes next, shown as a dollar amount across a number of accounts. Each account is then listed by masked number with its registration type, title and date opened. The final row holds the risk profile or IPS (investment policy statement) target, for which the template's example is "Moderate Growth — 70/30".